AirOps is a plugin listed in the Claude marketplace on claude.com, at https://claude.com/marketplace/plugins/airops. Its tagline reads "Craft content that wins AI search", and the listing offers an "Add to Claude" link. According to the listing's own description, the plugin lets a user access three things from AirOps: their workspaces, their Brand Kits and their AEO analytics.